# Troubleshooting the Schema `VectorDB` in Text to SQL with Claude

These entries cover the Python `VectorDB` class from the Claude Cookbook guide "Text to SQL with Claude" (September 23, 2024). The class stores VoyageAI embeddings (vectors representing text) of schema descriptions, so that only the relevant ones go into Claude's prompt.

**New tables or columns never show up in results.**
`load_data` does its work only when the store is empty:

```python
def load_data(self, data):
    if not self.embeddings:
        texts = [item["text"] for item in data]
```

The store is often not empty, because the constructor loads a pickle file, `./data/vector_db.pkl` by default, whenever that file exists. With embeddings restored from it, `load_data` has no effect. Remove the file or pass a different `db_path`. With no file present, embeddings, metadata and the query cache all start empty, and `load_data` embeds the texts 128 at a time, keeps each item's `"metadata"`, and saves.

**`search` returns fewer than `k` items.**
In `search(query, k=5, similarity_threshold=0.3)`, `k` is a ceiling. Entries are ranked by their `np.dot` score in descending order, and only those scoring at or above the threshold survive before the list is cut to `k`. The `"similarity"` value returned next to `"metadata"` in each result shows how close a match was.

**The embedding client has no key.**
Embeddings come from VoyageAI's `voyage-2` model, and the client reads its own environment variable:

```python
self.client = voyageai.Client(api_key=os.getenv("VOYAGE_API_KEY"))
```

Set `VOYAGE_API_KEY` before creating the `VectorDB`. It is separate from the `ANTHROPIC_API_KEY` that the guide sets for Claude.